A veterinary clinic's appointment assistant, written in Java, returned an odd answer from the Claude API last Tuesday. The developer is drafting a report to Anthropic and has so far pasted in only the prompt and an approximate time.

The report should include the request ID. That is the value of the `request-id` header on the HTTP response. The Anthropic Java SDK makes this value available through the `requestId()` method, provided the call is made as a raw response, meaning the HTTP response object and not just the parsed message:

```java
HttpResponseFor<Message> message = client.messages().withRawResponse().create(params);

Optional<String> requestId = message.requestId();
```

Here `client` is an `AnthropicClient` and `params` holds the message request. If the assistant stores `requestId` alongside each call from now on, the next report to Anthropic can carry the ID of the exact request in question.